**More than one bucket is at stake in a single attach**

Adding one customer's bucket can change whether Transcripts and Safety Cases show up across the buckets of your organization, and the bucket that you hold yourself is no exception. So an attach, or the registration of a customer's key, should wait for a conversation with your Anthropic account team. This applies while Enterprise Frontier Safeguards (EFS) on Claude Platform is in beta.